**Q: We run Claude Desktop on 3P with a private plugin marketplace. Could the model see the token used to pull it? And do I have to add our git server to `allowedEgressHosts`?**

No to both. A plugin marketplace is a `marketplace.json` catalog of Claude plugins, and Claude Desktop on 3P fetches the marketplaces listed in `allowedPluginMarketplaces` on the host operating system, outside the sandbox VM. The marketplace credential serves that fetch alone. It's never passed into the VM and never exposed to the model.

Your git server, or the HTTPS host if you serve the marketplace that way, needs no entry in `allowedEgressHosts`. Each device does have to be able to reach that host.